**Worked example: planning a Claude rollout with Anthropic's financial services guide**

Consider a hypothetical commercial bank that wants to bring Claude into its month-end close. The steps below show how its planners could use the structure of Anthropic's deployment guide for financial services.

1. **Check whether peers do this work with Claude.** Anthropic's article of May 5, 2026, "Deploying Claude across financial services," reported that firms were running Claude in month-end close, along with research, deal work, underwriting, claims, and model reviews. It added that most firms were using more than one Claude product, so the planners have reason to consider several products.

2. **Find the right sector.** The guide arranges its use cases under three sector groupings: investment banking and private equity, wealth and asset management, and retail and commercial banking. This bank would read the third. An asset manager would turn to the second, and a private equity firm to the first.

3. **Locate the current phase.** The guide's adoption playbook has three phases, named foundation, pilot, and scale. A bank that has not yet begun would start reading at foundation.

4. **Apply the advice for that phase.** Each stage comes with the actions and pro-tips that, according to Anthropic, work at that point. The planners would return to the playbook on reaching pilot and again on reaching scale.